**`allowed_domains` and `blocked_domains` in WebSearch**

`allowed_domains` and `blocked_domains` are the two lists Claude can use to scope results from Claude Code's built-in WebSearch tool. With `allowed_domains`, the results include only the hosts named in the list. With `blocked_domains`, the named hosts are excluded. A single WebSearch call can't combine the two lists, so each call uses at most one of them.